People unsure which projects to delegate to Claude Cowork can test each one against five criteria. A good candidate meets a few of them, and meeting all five is not required. The criteria ask whether more than one thing goes in, whether a file comes out, whether the task will be done again, whether the user already knows what good looks like, and whether the middle is the boring part. Austin Lau, growth marketing lead at Anthropic, calls these the five ingredients of a Claude Cowork-shaped task.